**People on my team keep saying Claude "gets stuck," but nobody can tell me why. Does a smart report show what's going wrong?**

The Most common pain points section covers this. In a smart report on Claude Enterprise, it shows what got in the way during sessions, organized by category. Example categories include a connector that wasn't set up, output that didn't match what was asked for, approval or sign-in gating, tool failures, and rework loops. Click into any category to see more information about it. If a connector that wasn't set up appears there, for instance, you have a specific cause to look into.